**`Could not resolve the configured HTTP proxy` and `Could not resolve gateway host <host>`**

Both are name-resolution errors from Claude Code's `/login` to a Claude apps gateway. The first means the hostname in `HTTPS_PROXY` or `HTTP_PROXY` doesn't resolve from the developer's machine. The second means the gateway's internal DNS name doesn't resolve. The typical cause of either is a machine that isn't on the corporate network, so connect to the network or VPN and retry. For the proxy error, the proxy URL may instead need fixing.